Handling a tool call from Claude breaks down into parsing, formatting and error handling, each tied to one identifier on Claude Platform. Parsing applies to `tool_use` blocks. Formatting applies to `tool_result` responses. Error handling is done with `is_error`. The tool runner in Anthropic's SDKs, a beta feature, takes over tool calls, tool results and error wrapping for developers who do not want to handle them manually.